An airport's lost-and-found matcher compares passengers' descriptions against logged items using Claude, around the clock. In code review, someone notices that its Okta sign-in function carries a memoizing decorator: the first token it ever fetches is the one it returns forever.

That decorator works against how Workload Identity Federation (WIF) operates. The Okta JWT is exchanged for an Anthropic access token that is short-lived. In Anthropic SDKs where the identity token option takes a token provider (a function that supplies the JWT, passed as `identity_token_provider` in Python), the SDK calls the provider again each time the Anthropic access token approaches expiry. The provider should return a fresh token on every call and should not cache one indefinitely. Removing the decorator fixes it: each call then posts to Okta's `/v1/token` endpoint and returns the new `access_token`. The SDK decides when to call the provider.